**Searching command history like bash or zsh**

Recalling earlier commands in Claude Code, in the style of bash and zsh, became possible in version 1.0.117 through a history search bound to Ctrl-R, and the 2.0.0 notes mention that shortcut too. The key had been used for something else before. Toggling the transcript was its earlier role, and that action was reassigned to Ctrl+O in Claude Code 1.0.113, the release in which piped input in interactive mode was also deprecated.